`name` and `status` are the two body parameters of Update API Key, the beta Claude API endpoint at `POST /v1/organizations/api_keys/{api_key_id}`. The first holds the name of the API key and the second holds its status. Neither is required, and each also accepts null. A request body may include one of them, both, or none; the reference example sends an empty object:

```json
{}
```